**Getting `CLINotFoundError` from a Python script. What CLI?**

I only wrote Python code that calls `query()` from `claude_agent_sdk`, so I don't see which command-line tool it's complaining about. How do I fix it?

**Answer:** The tool is the Claude Code CLI, the process that the Python Agent SDK communicates with. `CLINotFoundError` tells you that the SDK couldn't find it. Try reinstalling the package:

```bash
pip install --force-reinstall claude-agent-sdk
```

Run that command inside your virtual environment. On recent Debian, Ubuntu and Homebrew Python installs, `pip install` against system Python fails with `error: externally-managed-environment`. You can also import `CLINotFoundError` from `claude_agent_sdk`, catch it in a `try` block around your `async for` loop, and print the reinstall command so that whoever runs the script sees the fix.